**How to compare effort levels by thinking cost on Claude Platform**

Thinking, the reasoning Claude performs before answering, is stable on the Claude API, Amazon Bedrock (bedrock-runtime included), Claude Platform on AWS, Microsoft Foundry, and Claude Models on Google Cloud in both the Anthropic managed and Google managed forms. It is eligible for zero data retention (ZDR), with restrictions for Covered Models. The steps below use Claude API response fields.

1. **Collect your own prompts, hard ones included.** A lower effort level makes thinking less frequent and shorter, which saves tokens. Difficult tasks are where quality may fall, so they belong in the test.

2. **Run the set at each effort level you are considering.** Save the answers for grading.

3. **Record the counts.** Keep `usage.input_tokens`, `usage.output_tokens` and `usage.output_tokens_details.thinking_tokens`, the last being the share of output spent on thinking. For streamed responses, wait until the end: only the final `message_delta` event contains `output_tokens_details`.

4. **Convert tokens to money at your model's rates.** Claude Opus 5.5 charges $4 per million input tokens and $20 per million output tokens in USD. A run with a 2,000-token prompt, 3,000 thinking tokens and a 500-token answer costs $0.008, $0.06 and $0.01 for those parts. The reasoning outweighs the prompt and answer combined.

5. **Include follow-up turns.** In that Claude Opus 5.5 example, the next turn takes in the 3,000 thinking tokens as input, next to the prompt and the answer.

6. **Set cost beside quality.** Choose the lowest effort level whose answers on the hard prompts still meet your standard.